**Our Owner flipped on Smart Reports MCP for the whole Claude Enterprise org, so everyone with access should be able to use it right away, correct?**

Not yet, because the Owner's switch is only the first of two steps. An Owner first turns on Smart Reports MCP under Organization settings > Organization > Capabilities > Analytics. Then each person who wants to use it has to turn it on under their own Settings > Capabilities. There may also be a wait: after it is turned on, the organization's usage data can take a few days to show. Smart Reports MCP is the beta feature, announced on Dec 17, 2026, that lets admins ask Claude in a chat how their organization uses Claude.